# Receiving and sending raw audio in the Linux Zoom Video SDK, compared

Raw audio moves in two directions in the Zoom Video SDK on Linux, and each direction has its own interface. The Zoom plugin's guide in Anthropic's knowledge-work-plugins repository shows both.

| | Receiving | Sending |
|---|---|---|
| Interface | `IZoomVideoSDKDelegate` | `IZoomVideoSDKVirtualAudioMic` |
| Object passed to the app | `AudioRawData*` | `IZoomVideoSDKAudioSender*` |
| Callbacks shown | Two | Four |

**Receiving.** Mixed audio reaches `onMixedAudioRawDataReceived`, and per-user audio reaches `onOneWayAudioRawDataReceived`, which also carries the user as a second argument.

```cpp
void onMixedAudioRawDataReceived(AudioRawData* data) override {
    char* buffer = data->GetBuffer();           // PCM 16-bit
    unsigned int len = data->GetBufferLen();    // Bytes
    unsigned int sampleRate = data->GetSampleRate();  // Hz
    unsigned int channels = data->GetChannelNum();    // 1=mono, 2=stereo
    
    // Play or save audio
    PlayAudio(buffer, len, sampleRate, channels);
}

void onOneWayAudioRawDataReceived(AudioRawData* data, IZoomVideoSDKUser* user) override {
    // Per-user audio
}
```

The four getters describe the buffer: 16-bit PCM samples, a length counted in bytes, a sample rate in Hz, and a channel number of 1 for mono or 2 for stereo.

**Sending.** Custom audio goes out through a virtual mic that the app implements. The sender pointer is saved in `onMicInitialize` and reset to `nullptr` in `onMicUninitialized`; `onMicStartSend` and `onMicStopSend` are the other two callbacks.

A virtual mic is a virtual device, and the guide's summary table lists virtual devices as the means for custom media injection. That table also covers the display side of Linux development, where it calls Qt integration recommended, GTK integration supported, SDL2 "Best performance" and OpenGL "Maximum performance".